**Can a request go somewhere else once Claude Fable 5.2 declines it?**

Yes: a declined request can be sent again to a different model. An application recognizes the situation by `stop_reason: "refusal"`, which Claude Fable 5.2 returns when one of its safety classifiers declines, and `stop_details.category` shows which kind of refusal it was. Retrying the request on another model after such a response is called fallback.